A client-services rep spends part of every week downloading documents by hand for one customer and wants the chore gone. An account manager at ABC Legal, a legal document delivery company, had such a weekly task, according to Anthropic's August 2026 customer story. A customer wanted specific records pulled on an ongoing basis from EvidenceChain.com, ABC Legal's proprietary site where courts, plaintiffs and defendants look up the record of a service completed in the field. The EvidenceChain™ Delivery Agent, built with Claude Managed Agents, took it over. It pulls a database report for matching jobs, retrieves each PDF with a browser built into the Managed Agent, and delivers it to the customer's FTP server daily. The account manager had never automated anything and built it in about an hour by describing it to Claude Code.